Dmitri is writing a Windows console tool that joins a video session. The join call reports success, yet the code meant to run once he is inside the session never executes.

The Zoom Video SDK Windows troubleshooting guide, part of the Zoom plugin in Anthropic's knowledge-work-plugins repository, covers this case: `joinSession` returns success but `onSessionJoin` never fires. It names a missing Windows message loop as the cause, and its checklist gives the same likely cause whenever callbacks don't fire. The fix is a loop that takes messages off the queue, translates and dispatches them, and then sleeps briefly:

```cpp
while (!done) {
    MSG msg;
    while (PeekMessage(&msg, NULL, 0, 0, PM_REMOVE)) {
        TranslateMessage(&msg);
        DispatchMessage(&msg);
    }
    Sleep(10);
}
```

The inner loop handles every waiting message, and `Sleep(10)` runs before the next pass.